**Q: I'm new to the Claude for Manufacturing plugin. If data-consolidate finds that my two exports cover different dates, what happens next? Do I get a say?**

You do. When the data-consolidate skill finds a date-window mismatch (Class 7, where two sources cover different date ranges), it proposes two options and leaves the choice to the user. One is to narrow the join to the overlapping window, meaning the days that both sources cover. The other is to wait for the next export and re-run. Whichever you pick, the skill tells Claude to report the overlapping window explicitly. Its stated reason is that every total reported below that window is scoped to it.